# Decision guide: where to set a Claude session limit, and which durations exist

Shortened session length forces an organization's users to sign in again after a fixed period. It helps protect the organization by bounding the time a compromised session could stay valid. The location of the setting and the available values depend on whether you manage an Enterprise organization or a Console account.

| | Enterprise organization | Console account |
|---|---|---|
| Who logs in | Owner, Primary Owner, or member with a custom role that has Identity & Access set to "Can manage" | Admin |
| Where to look | Security section | Security page, then the Policies section |
| Durations | 1 day, 7 days, 14 days, 28 days | 1 day, 3 days, 7 days |

From that point the procedure is the same in both places: click "Enable" next to Shortened session length, choose a duration in the dropdown, and click "Enable" again to confirm.

**If you want the same limit in both.** Only 1 day and 7 days appear on both lists.

**If you want 3 days.** That value is offered in Console only. An Enterprise organization's nearest choices are 1 day and 7 days.

**If you want two or four weeks.** The 14-day and 28-day options belong to Enterprise. The longest duration a Console Admin can select is 7 days.

**If you want the tightest bound.** One day is the shortest option in either place. It leaves a compromised session the least time and asks users to sign in most often.